**A service worker that fails to enable SharedArrayBuffer**

An unregistered service worker, or one placed somewhere other than the root, is what the Zoom plugin's guide blames when header-free SharedArrayBuffer setup for the Zoom Meeting SDK Web isn't working. Registration can be inspected under DevTools > Application > Service Workers, and a hard refresh with Ctrl+Shift+R is also worth trying. The first item on the guide's list concerns file location: the root directory must contain `coi-serviceworker.js`, the script from the coi-serviceworker project.